**Tuning monitoring output and how settings get picked up**

Sofia looks after observability at a payments startup. She wants traces from Claude Desktop in her dashboards, shorter attribute values, and a say in how often laptops look for changed settings.

These are managed-configuration keys of Claude Desktop on 3P (third-party mode), in the Telemetry & updates category, and each also works with the Admin Console:

- `otlpTracesEnabled`: Export traces
- `otlpAttrMaxChars`: Telemetry attribute length limit
- `otlpContentCapture`: Content capture
- `rateChatsEnabled`: Rate chats
- `configRecheckIntervalMinutes`: Configuration re-check interval
- `relaunchEnforcementHours`: Configuration relaunch window
- `disableLocalConfigCache`: Keep only your organization ID and restrictions on disk

Her three goals map to `otlpTracesEnabled`, `otlpAttrMaxChars` and `configRecheckIntervalMinutes`. The text after each key is the name the app shows for it.